A pizzeria chain tests its online ordering with `claude-haiku-5-5`. The cart page hangs on a loading wheel, and the run fills with near-identical screenshots that explain nothing.

Two optional members of the Claude API's browser use tool expose the cause. `read_network` can reveal the failed request behind a spinner, and `read_console` the script error behind a dead button. Both are off by default; turn them on only if the application's browser automation implements them and the task needs them.

```json
{
  "type": "browser_toolset_20260801",
  "configs": {
    "read_console": { "enabled": true },
    "read_network": { "enabled": true }
  }
}
```

The page controls these entries, and they often contain secrets such as tokens in request URLs. Before returning them, the application should redact credential-like values that don't belong in Claude's context and truncate very long lines.